**I only use Claude to write code in my editor. Is there any point in involving it after I deploy?**

Yes. Claude is useful beyond writing code in an editor: it can also monitor production applications and automatically fix errors as they occur. That combination gives you an automated debugging workflow, in which Claude looks at the errors your live application produces and works on fixes for them. The payoff is timing, because the workflow can catch and resolve issues before they impact your users. The Claude with Amazon Bedrock course on Claude Academy demonstrates this pattern with a chatbot application deployed to AWS.